A backend developer at a telecom provider assembles each request to the plan-change assistant from instructions, tool definitions, customer details and chat history. Does the order of those pieces matter?

It does, because prompt caching is prefix-based: a request reads from cache up to the first byte that differs from a previous request. Anthropic's commerce agents guide (September 2, 2026) therefore orders a request in three segments by how often they change.

Global comes first. It holds most of the system prompt and the tool definitions, identical across every session. The developer keeps it byte-identical across turns and sessions and puts a cache breakpoint, the marker for where a cached portion ends, at its end. Session comes second, with per-user context and conversation history that differ across sessions but stay stable within one. Volatile comes last and holds anything that changes within a session.